**Q: I juggle several Claude Code sessions in VS Code and often scroll back to find things I asked earlier. Is there a quicker way to move around?**

There is, starting with version 2.1.339 of the Claude Code extension for VS Code. That release added features to New Look, the extension's redesigned chat panel and sessions list, including commands to jump between your sessions and commands to jump between your earlier prompts. Anthropic's December 7, 2026 changelog gives those commands as examples of the New Look features in 2.1.339.

New Look itself works from version 2.1.333, but these commands came with 2.1.339. If New Look isn't on yet, check New Look (`claudeCode.newLook`) on the User tab of VS Code settings and reload the window.